**Worked example: putting a Zoom Virtual Agent page in order**

Suppose a developer drafts this plan for a web page that uses Zoom Virtual Agent:

1. Inject the script with the API key and env.
2. Call `show`.
3. Register listeners for `show` and `engagement_started`.

Checked against the web lifecycle in the virtual-agent skill of the Zoom plugin for Claude, the draft departs from the listed order in three places.

The first problem is the missing wait. Once the script is injected, the skill has the page wait for `zoomCampaignSdk:ready` or use `waitForReady()`, and listeners and control calls come only after that.

Second, the draft's last two steps are reversed. The skill names `open`, `close`, `show`, `hide` and `endChat` as the control calls, and it has them executed after event listeners are registered. Both listeners in the draft use valid names, since the skill lists six web events: `open`, `close`, `show`, `hide`, `engagement_started` and `engagement_ended`.

Third, the draft has no cleanup. The skill's lifecycle ends with the removal of event listeners during page teardown.

With those corrections, the plan reads:

1. Inject the script with the API key and env.
2. Wait for `zoomCampaignSdk:ready` or `waitForReady()`.
3. Register listeners for `show` and `engagement_started`.
4. Call `show`.
5. Remove both listeners during page teardown.